**Q: I figured that if my MCP tool description is a bit vague, the worst case is that Claude gets an error and I notice. Isn't that right?**

Unfortunately not. A missing limit or input convention forces Claude to guess, and a wrong guess can go through with no error message at all.

Take a meeting-room tool called `find_available_rooms`, described only as "Find rooms that are available for one hour and seat enough people," with an `hour` input that is a whole number. A staff member asks for a room with a projector for six people at 2 p.m. tomorrow. The tool doesn't check equipment, and it treats 2 as two in the morning because it uses a 24-hour clock. Claude could offer a room with no projector and book it for 2 a.m., and nothing would warn anyone.